**Q: As I understand it, a member who owns a plugin can share it with one colleague, a group, or everyone, and I can look those grants up through the Claude API. Do I have that right?**

You do. List Plugin Shares, one of the Claude API's beta Organization endpoints, lists the shares that the owner of a member-owned Plugin has given:

```
GET /v1/organizations/plugins/{plugin_id}/shares
```

A share has one of three audiences: every member of the organization, an RBAC (role-based access control) Group, or one member. The list is ordered with the most recently granted share first. Organization-owned Plugins use installation settings to say which members they are for, listed at `GET /v1/organizations/plugins/{plugin_id}/installation_settings`.